**How to Unblock Tradeoff Levers in a Claude API Project**

Lowering `effort`, tightening budgets, changing model and adopting a multi-model architecture are *tradeoff levers*: they cut Claude API spend by exchanging cost for intelligence. A `/claude-api cost-optimize` pass won't apply one that still needs an eval, which is a test of output quality. This procedure moves such a lever forward.

**1. Find the blocked diffs.** Each diff in the report is tagged *applied and measured*, *proposed* or *needs an eval*. Collect those with the last tag. They are unapplied proposals, and each lists its expected savings together with its published quality cost.

**2. Get an eval.** The cost workflow has a minimal eval recipe. If the project calls for a fuller one, run:

```
/claude-api build-eval
```

**3. Pick a way to test.** An eval opens two routes.

- To find out whether the levers already shortlisted pay off, use the cost workflow's validation step. It measures that shortlist, making one change at a time against the eval and keeping or reverting each.
- To let a search look for savings independently, run the command below and give it the goal "Cut cost per request".

```
/claude-api hillclimb
```

**4. Approve the measurement runs.** Having an eval is not enough for a diff to become *applied and measured*. That status exists only where the user approved the runs. A lever whose runs go unapproved remains a proposal, still showing expected savings and published quality cost.

Because a tradeoff changes what the model can do, step down one notch at a time against the eval when lowering `effort` or dropping a model tier.